**Klaviyo Skills – Automations.app**

Klaviyo Skills – Automations.app is a plugin listed in the Claude plugin marketplace (claude.com/marketplace/plugins), where it can be added to Claude. According to its listing, the plugin bundles 12 Klaviyo skills. The areas they cover are ecommerce flows, audiences, consent, email and SMS, signup forms, campaign testing, reporting, deliverability, and read-only API planning. Skills named in the listing include `klaviyo-ab-testing`, `klaviyo-account-audit` and `klaviyo-deliverability`.